**Do I have to work out which MCP tool comes last so I can put the cache marker on it?**

No. In a Claude API request, an `mcp_toolset` entry expands into a set of tools, and you don't control the order of the tools within that set. The API handles this for you: put `"cache_control": {"type": "ephemeral"}` on the `mcp_toolset` entry itself, and the API applies the breakpoint to the final tool after expansion.

The result matches the usual pattern for ordinary tools, where you mark the last tool in the `tools` array and the prefix is cached from the first tool through that breakpoint. For an `mcp_toolset`, the breakpoint lands on the last tool in the set, whichever one that turns out to be.